The Turo plugin in the Claude marketplace works from a description of a trip, according to its listing. A user tells Claude what the plans are, and the listing says tailored vehicle recommendations come back in seconds. It gives two examples of such needs: "an SUV for Tahoe" and "a convertible for the coast."